While modeling data types for a Model Context Protocol (MCP) client library, Adaeze needs to know which choices a client has when it asks a server for change alerts, and which of them she must always fill in. The type she needs in MCP version 2026-07-28 is `SubscriptionFilter`, sent as the `notifications` field of a `subscriptions/listen` request. It has four fields, and all four are optional:

```ts
interface SubscriptionFilter {
  toolsListChanged?: boolean;
  promptsListChanged?: boolean;
  resourcesListChanged?: boolean;
  resourceSubscriptions?: string[];
}
```

Three are booleans. The fourth, `resourceSubscriptions`, is an array of strings holding resource URIs. Adaeze can let callers of her library set any combination and omit the rest. Omitting a field has a consequence, though: every notification type is opt-in, and the server MUST NOT send types that the filter does not explicitly request.